**Replacing a file in a self-hosted Agent Proxy Secret**

A Kubernetes Secret read by Claude Code's self-hosted Agent Proxy pod is replaced with a new Secret when one of its files changes. The steps are:

1. Create a new Secret containing the new file and each other file that the pod reads from the old Secret.
2. Point the pod at the new Secret.
3. Wait for the rollout to finish.
4. Delete the old Secret once the `API:` line of `doctor` passes and a session works through the proxy.